A QA tester wants to block exactly one oddly named file, with an asterisk in its name, that has not been created yet. A plain string would be read as a wildcard pattern.

Anthropic Sandbox Runtime (srt) lets him name a path and nothing else by writing an object in place of the string:

```json
{
  "filesystem": {
    "denyWrite": [{ "path": "/work/*.env", "literal": true }]
  }
}
```

An entry marked this way is never a pattern, whether or not the path exists. It can therefore deny a file that is not there yet in a folder that is not there yet.

One limit applies to reads. On Linux, a `denyRead` for a path that does not exist when the command is wrapped hides nothing in that command, whether the entry is marked or not.